Hikers using a trail guide app ask things like "where can I refill my bottle?", and the map should light up the waypoint behind the answer. Waypoint descriptions go to `claude-opus-5-6` as separate text blocks in one document.

That arrangement is a custom content document, and with the Claude API's citations feature enabled, a reference to it has the type `content_block_location`:

```json
{
  "type": "content_block_location",
  "cited_text": "Spring beside the footbridge.",
  "document_index": 0,
  "document_title": "Ridge Trail",
  "start_block_index": 2,
  "end_block_index": 3
}
```

`document_index` and `document_title` identify the document. `start_block_index` (counted from 0) and `end_block_index` (exclusive) give the range of blocks, here the third waypoint alone, which the app maps to a marker. `cited_text` carries the quoted passage for the marker's tooltip. That field does not count toward output tokens, so a long waypoint description returned there adds nothing to the output token total.